**Blocking plugins whose pin state could not be assessed**

Setting `fail-on-unpinned-autoexec: true` does not stop a marketplace entry whose pin state was never assessed; blocking it requires gating on the `assessed` field of the `pin-scanned` output. Such an entry shows `assessed: false` along with a `pin-state not assessed` warning. It arises when `.mcp.json`, `plugin.json` or the `.claude-plugin` folder is a committed symlink, or when a manifest sits in git LFS. Those are not followed or fetched, because the checkout treats symlinks as plain files and skips LFS smudge. This is the behavior of the static pin check in scan-plugins, from anthropics/claude-plugins-community.